# Reference: account, market data and tax lot tools in Public Holdings

The Public Holdings connector, which brings a Public investment portfolio into Claude, lists 24 tools in the Claude marketplace. One is called `check_setup`. Each of the other 23 has a name that begins with `get_`. Thirteen of those 23 are grouped below by the subject that their names indicate.

**Accounts, portfolio and orders**

```
get_accounts
get_portfolio
get_history
get_order
get_orders
```

Orders have both a singular tool, `get_order`, and a plural tool, `get_orders`.

**Instruments and market data**

```
get_all_instruments
get_instrument
get_quotes
get_price_history
get_bond_details
```

Two names in the connector contain the word "history" and are easy to confuse. `get_history` sits with the account, portfolio and order tools, while `get_price_history` sits with the market data tools. Bonds are represented by name in `get_bond_details`.

**Tax lots**

```
get_tax_lots
get_tax_lots_csv
get_tax_lots_for_symbol
```

All three tax lot tools share the stem `get_tax_lots`. One uses the stem alone, one adds the suffix `_csv`, and one adds the suffix `_for_symbol`.

| Group | Number of tools |
|---|---|
| Accounts, portfolio and orders | 5 |
| Instruments and market data | 5 |
| Tax lots | 3 |

These three groups and `check_setup` account for 14 of the 24 tools in Public Holdings. The remaining ten are four option tools, one strategy quote tool and five event tools.